Take two workspaces on Claude Platform. The first was just created with Anthropic-managed storage and default settings, so Anthropic's approved reviewers can examine what the automated misuse checks find. The second uses Enterprise Frontier Safeguards, and in it that review by Anthropic is off at all times. The setting that defaults to on in the first workspace and is always off in the second is Anthropic Human Review.